Most of the toil in research sits in analysis, according to Anthropic. Its answer is a set of end-to-end pipelines in which kernels persist, agents perform quality control (QC) on what they produce, and a scientist's work can branch so that alternative approaches get tried. Claude Science runs these pipelines, and the product guide for Claude Science describes them under the stage heading "Analyze."